# Four Mistaken Beliefs About Agent Skills

Each Agent Skill is defined by a `SKILL.md` file, with `name` and `description` fields at the top and instructions for Claude underneath. Newcomers often hold one of these beliefs about it.

**"A friendly description works best."** Wording like "I can help you process Excel files" or "You can use this to process Excel files" should be avoided. The description is injected into the system prompt, where an inconsistent point of view can cause discovery problems. Third person is the rule: "Processes Excel files and generates reports".

**"Putting the brand in the name makes the purpose clear."** The words `anthropic` and `claude` are reserved, which rules out `anthropic-helper` and `claude-tools`. The `name` field is also limited to lowercase letters, numbers and hyphens, so `testing-code` is valid while `Testing_Code` is not.

**"All instructions belong in `SKILL.md`."** That file is meant as an overview, comparable to the table of contents in an onboarding guide, which points Claude to detail as needed. This approach is called progressive disclosure. Performance is best with a body under 500 lines, and a body nearing that size should be split into separate files.

**"Claude loads the whole directory at once."** Anthropic's example `pdf/` Skill shows three separate treatments:

| File | Role | Treatment |
|---|---|---|
| `SKILL.md` | Main instructions | Loaded when triggered |
| `FORMS.md` | Form-filling guide | Loaded as needed |
| `reference.md` | API reference | Loaded as needed |
| `examples.md` | Usage examples | Loaded as needed |
| `scripts/analyze_form.py` | Utility script | Run, not loaded |

Two more scripts accompany `analyze_form.py`: `fill_form.py` fills forms and `validate.py` validates.